**Q: Beginner question: when Claude's browser use tool wants to click something, how does it say where?**

Through the `target` object in the `left_click` call's `input`. In the Claude API's `browser_toolset_20260801`, a target takes one of two forms, and its `type` tells you which. When `type` is `"ref"`, `target["ref"]` holds an element reference such as `ref_3`, an identifier that an earlier `read_page` or `find` result attached to an element. Otherwise the target is a viewport coordinate given by `x` and `y`. A Python stub, called as `click(tool_input["target"])`, covers both:

```python
def click(target):
    if target["type"] == "ref":
        return f"clicked {target['ref']}"
    return f"clicked at ({target['x']}, {target['y']})"
```

Replace the return lines with real clicks in your browser automation.